**Q: Nobody has told us either way whether we qualify for zero retention on Claude Opus 5.6 through our cloud provider. What do we run in the meantime?**

Use Claude Opus 5.6 with 30-day retention. It's a Covered Model, meaning it requires 30-day data retention unless your organization qualifies to use it with zero data retention. For organizations that reach Claude through a cloud provider, 30-day retention is the rule unless Anthropic has confirmed eligibility.

To change that, ask your account team whether you can use the model with zero data retention on that provider. Amazon Bedrock customers have a second route, because AWS can also confirm eligibility there. On Amazon Bedrock and Google Cloud's Agent Platform, retained data stays within the cloud provider's environment.